Usage credits are a pay-as-you-go option for individuals subscribed to a paid Claude plan: Pro, Max, or Ultra. They take over when the usage included in the plan runs out, so the subscriber can continue working instead of being blocked. Usage from that point is consumption-based and billed at standard API rates. The cost is not part of the subscription price. Usage credits are charged separately from the Claude subscription and show up on the bill as additional charges.